An empty folder greeted the agent on its first run for a community orchestra's sheet-music tool. The developer had expected the repository of MusicXML parts to be there already, and the agent had nothing to transpose.

The tool runs on Claude Managed Agents (beta) with self-hosted sandboxes, meaning the agent's tools execute in containers on the developer's own infrastructure. Anthropic doesn't mount files or GitHub repositories into those sandboxes, so nothing arrives automatically.

Putting the parts in place is the job of the developer's launch code: the spawn script or `--on-work` handler that `ant beta:worker poll --on-work` calls for each claimed session. The app records a reference, such as a commit SHA, in the session's `metadata`. The handler retrieves the session with `GET /v1/sessions/{session_id}`, reads that reference, and checks the parts out into the working directory before any tool runs.